Classifying a large pile of short comments that adds up to 20 million input tokens and 2 million output tokens can cost $1.50 in a batch, at $0.05 and $0.25 per million tokens. Those rates, the lowest on Claude's Message Batches API, hold only for prompts up to 100,000 tokens. Longer prompts pay $0.25 input and $1.25 output per million, which is half the $0.50 and $2.50 charged for Claude Haiku 4.5. The model with this two-tier batch pricing is Claude Haiku 5.5.